**My colleague and I list rate limits for the same workspace and disagree about what a missing group means. She says inherited, I say not applicable. Who's right?**

Either of you can be, depending on the `include_inherited` query parameter of the Rate Limits API workspace list endpoint.

Left at its default of `false`, the response contains only overrides, meaning limits set specifically for that workspace. A group that is absent has no override and inherits the organization-level limit, which is her reading.

With `include_inherited=true`, inherited groups are listed too. Absence then has two possible causes: the group doesn't apply to the workspace, or the organization has no limit set for it. A model group applies when the workspace can access at least one of its models.